**`startLiveTranscription()` in the Zoom plugin's Windows example**

`startLiveTranscription()` is the function with which the Zoom plugin's Windows Meeting SDK example (anthropics/knowledge-work-plugins) begins live transcription with translation. It makes four calls on `IClosedCaptionController`, the caption interface, in this order: `StartLiveTranscription()`, `SetMeetingSpokenLanguage(0)`, `SetTranslationLanguage(1)` and `EnableReceiveSpokenLanguageContent(true)`. Every returned `SDKError` is compared with `SDKERR_SUCCESS`, and a mismatch prints an error message.

```cpp
SDKError err;

err = g_captionController->StartLiveTranscription();
if (err != SDKERR_SUCCESS) {
    std::cerr << "Failed to start transcription: " << err << std::endl;
}

err = g_captionController->SetMeetingSpokenLanguage(0);
if (err != SDKERR_SUCCESS) {
    std::cerr << "Failed to set spoken language: " << err << std::endl;
}

err = g_captionController->SetTranslationLanguage(1);
if (err != SDKERR_SUCCESS) {
    std::cerr << "Failed to set translation language: " << err << std::endl;
}

err = g_captionController->EnableReceiveSpokenLanguageContent(true);
if (err != SDKERR_SUCCESS) {
    std::cerr << "Failed to enable spoken language content: " << err << std::endl;
}
```